**Q: Claude Fable 5.2 token limits: context and output?**

Claude Fable 5.2 has a 1M token context window and 128K max output tokens, according to Anthropic's changelog entry for the model. These are two separate limits. The context window, at 1M tokens, is how much text the model can work with at once. The max output figure, 128K tokens, caps how much Claude Fable 5.2 can generate in a response. Both numbers describe the model called with the ID `claude-fable-5-2`.